Five read-only Teams tools come with Claude's Microsoft 365 connector for work or school accounts. `chat_message_search` searches chat and channel messages with `Chat.Read` and `ChannelMessage.Read.All`. `teams_list_chats` lists the user's chats with `Chat.Read`. `teams_list_teams` lists the teams the user belongs to with `Team.ReadBasic.All`. `teams_list_channels` lists a team's channels with `Channel.ReadBasic.All`. `teams_list_channel_messages` reads messages in a channel with `ChannelMessage.Read.All`.